**How to let a Go program finish a tool conversation in one call**

Anthropic's Go SDK includes the tool runner, which is in beta. The runner yields Claude's messages one after another. Whenever a message requests a tool, the runner executes that tool, delivers the result to Claude automatically, and moves on to Claude's next message.

**Step 1: build the runner.** `NewToolRunner` takes a slice of `anthropic.BetaTool` values first. The request settings follow in `BetaMessageNewParams`, nested inside `BetaToolRunnerParams`. Here `getWeather` and `calculateSum` are tools defined earlier with the SDK's helpers.

```go
client := anthropic.NewClient()
ctx := context.Background()

runner := client.Beta.Messages.NewToolRunner(
	[]anthropic.BetaTool{getWeather, calculateSum},
	anthropic.BetaToolRunnerParams{
		BetaMessageNewParams: anthropic.BetaMessageNewParams{
			Model:     anthropic.ModelClaudeOpus5_6,
			MaxTokens: 1024,
			Messages: []anthropic.BetaMessageParam{
				anthropic.NewBetaUserMessage(anthropic.NewBetaTextBlock(
					"What's the weather like in Paris?",
				)),
			},
		},
	},
)
```

**Step 2: run it and check the error.** `RunToCompletion` returns the final message together with an error value.

```go
finalMessage, err := runner.RunToCompletion(ctx)
if err != nil {
	log.Fatal(err)
}
for _, block := range finalMessage.Content {
	if textBlock, ok := block.AsAny().(anthropic.BetaTextBlock); ok {
		fmt.Println(textBlock.Text)
	}
}
```

**Step 3: consider a limit.** An optional cap stops the runner after a set number of iterations. Go spells it `MaxIterations`. Teammates working in other languages may know it as `max_iterations`, as `maxIterations` in C# and PHP, or as `.maxIterations()` in Java.

This recipe does not transfer to Rust. Because the Rust SDK lacks a tool runner, a Rust version of the program has to use the manual loop, handling tool calls, tool results and conversation management in its own code.